A QA engineer, Kwame, pastes the same paragraph into his agent's chat every time he needs a dice roll for a game test: run this command, swap in this number. He wants to store those steps once, but he can't tell which part of a reusable file should hold them.

An Agent Skill, a folder containing a `SKILL.md` file, has a place for them. The frontmatter at the top, between `---` lines, carries the skill's `name` and `description`. Everything below the frontmatter is the body, which holds the instructions that the agent follows when the skill activates. Kwame's steps go in the body:

````markdown
To roll a die, use the following command that generates a random number from 1
to the given number of sides:

```bash
echo $((RANDOM % <sides> + 1))
```

Replace `<sides>` with the number of sides on the die (e.g., 6 for a standard
die, 20 for a d20).
````